**We alternate turns between Claude Fable 5.2 and Claude Mythos 5.2, on threads that began on older models. Where do we lose reasoning?**

Nowhere from the switches, as long as the older models are on the list. Claude Fable 5.2 and Claude Mythos 5.2 read each other's `thinking` blocks. Both also read blocks from Claude Fable 5.1, Mythos 5.1, Fable 5, Mythos 5, Opus 5.5, Opus 5, Sonnet 5.5, Haiku 5.5 and earlier Opus, Sonnet and Haiku models, on every platform that offers both models. Each move from those onto either 5.2 model is an upgrade that keeps the reasoning.

Two other rules still apply. Both models enforce the check against edited history on every account, and their blocks work only in the producing account or a linked one.